Six task areas have their own skill in one Claude Marketplace plugin: publishing pages as artifacts (`folder-artifacts`), working with files (`folder-files`), getting started (`folder-onboarding`), selling or giving away files (`folder-selling`), sharing by link (`folder-sharing`) and putting a folder online as a site (`folder-websites`). These skills come packaged with a connector that points at `mcp.folder.dev`. The connector and the plugin that holds all of these parts are both named Folder.